**Checklist for the day EFS goes on in a customer's linked workspace**

This list is for a platform operator who is enabling Enterprise Frontier Safeguards (EFS) with a customer-held bucket in a linked workspace, meaning a workspace already tied to one customer's user profile.

**Before any change**

- Confirm that the workspace is not on Legacy zero data retention (Legacy ZDR). If it is, stop here, because EFS can't be turned on for it. Create a new linked workspace for the customer and move their traffic there.
- Obtain an Admin API credential that can attach storage.
- Ask whether the customer uses a key. If so, hold back every request through the workspace, test requests included, until the key is attached.
- Review what turning on EFS changes. For a workspace that carries traffic, also review when and where Access Transparency turns on.

**The bucket request**

- Attach the bucket and turn off Anthropic Human Review together, in a single request.
- Give `transcripts_storage` the same bucket that `safeguards_storage` has.
- Check the response for `baa_confirmation_required`. If it appears, switch paths and create a new linked workspace in the Claude Console.

**The key**

- For a customer with a key, either include it in the bucket request or attach it with a later request. Both are allowed.
- If the key goes in later, keep the workspace free of requests during the gap, even though the bucket is already attached.
- For a customer without a key, this step does not apply.